Putting a new secret into a Claude Tag Bundle is an all-or-nothing operation: either the API accepts every field and returns the created credential, or it refuses one and saves nothing. The caller supplies a name in `display_name`, hosts in `allowed_hosts`, the secret and its settings in `auth`, and optionally paths in `path_prefixes`. In the beta Claude Tag API, for Claude Enterprise organizations only, the request that does this is `POST https://api.anthropic.com/v1/organizations/claude_tag/bundles/{bundle_id}/credentials`.